**Q: What counts as a "protocol deviation" in Anthropic's clinical-trial-protocol skill?**

The skill, published in the anthropics/healthcare GitHub repository, defines a protocol deviation as "Any departure from protocol procedures, inclusion/exclusion criteria, or good clinical practice." Three kinds of departure fall under that wording: straying from the procedures the protocol lays out, straying from the criteria that decide who may be included in or excluded from the study, and straying from good clinical practice (GCP). The definition opens Section 10.10, Protocol Deviations, of the preliminary protocols the skill drafts. That subsection then sorts each deviation into one of two classes, major or minor.